Students upload chemistry lab reports to a feedback tool, and a fair number submit the blank template or last week's history essay by mistake. Claude responds with several polite paragraphs about why no feedback is possible. The developer detects these replies with keyword matching and throws them away, after paying for every token.

A stop sequence on the Claude API can serve as a content-aware early exit. A stop sequence is a string that ends generation when the model emits it. The developer registers a sentinel such as `<CANNOT_REVIEW>` as a stop sequence and adds a line to the prompt:

```text
If the upload is not a lab report you can assess, output <CANNOT_REVIEW>.
```

Generation ends at the sentinel instead of spending tokens on an explanation. Valid reports still get full feedback, which a low `max_tokens` would cut off mid-thought.